Priya administers Claude for a logistics company on an Enterprise plan. In October she switched the merged chat-and-agent experience off for her "Warehouse leads" custom role and assumed the matter was closed. Nobody ever touched the organization-wide switch.

That role-level choice does not hold. The feature is the new unified Claude experience, shown in admin settings as Chat and Cowork unified. It turns on by default on November 16, 2026 where no admin has set it for the organization. On December 8, 2026, an organization still on by default gets it on every custom role with both Chat and code execution selected, including roles where an admin turned it off.

Priya can switch it off for the role again after December 8. The December change skips any organization where an admin has turned Chat and Cowork unified on or off at the organization level.